Lucia, a sales analyst, asks Claude the same question in her team's Slack channel and in a private one-to-one message, and wonders whose access is behind each answer.

With Claude Tag, Claude working in Slack, it depends on where she asks. In channels and group direct messages (DMs), Claude Tag uses its own service accounts, which the organization created for it in each tool. In one-to-one DMs it uses the asker's own claude.ai account, so Lucia's private message runs on her account. Someone who hasn't connected a Claude account gets Claude Tag's own accounts in one-to-one DMs, for a limited time only.

There is one more route. In a channel or group DM, Lucia's own connectors can also serve her own request after she allows it, and that work is recorded under her name.